An engineering director at a travel booking company is asked to approve work on a background process that would note travelers' preferences after each chat turn. He wants to know whether moving that job out of the conversation costs anything in speed or in what gets remembered.

Anthropic's September 2, 2026 post "A guide to the anatomy of effective commerce agents" addresses both points. It reports that asynchronous memory writing, where an agent in a separate thread or process reads the conversation and updates the fact store, adds nothing to the conversation's latency. It also reports that the approach achieved 13% higher fact recall on Anthropic's internal commerce memory eval suite.

That 13% figure is Anthropic's own measurement on its own suite. The design it describes runs the writer at the end of each turn, or every few turns in a long session.